Session-specific facts have to be moved out of the `system` prompt and out of the opening message for preserved thinking to hold on the Claude API. The list covers date and time, the user or account line, working directory, environment, feature flags, model and client version, and instruction files that only the developer controls. On models with preserved thinking, including Claude Fable 5.2 and Opus 5.5+, thinking blocks are checked against the prompt and all earlier messages, so re-rendering any such value there is an edit. These facts are announced once, and later changes arrive as appended messages.